# A planning conversation about Claude Sonnet 5.6

Priya maintains three components, and Tomás asked how each one reaches Claude Sonnet 5.6.

**Tomás:** Start with the chat backend on Claude Sonnet 5.5.

**Priya:** It calls the Messages API. On Claude Sonnet 5.6, thinking can't be disabled, and editing earlier turns returns errors by default. We trim old messages while sending thinking blocks back, so that has to stop. The per-token price doesn't move.

**Tomás:** And the extraction job on Claude Sonnet 5?

**Priya:** The same two issues, plus forced tool use, meaning a tool choice of `any` or `tool`, which now errors. Input and output prices match what we pay today.

**Tomás:** Does anything change silently?

**Priya:** Effort, the parameter that controls how much the model thinks. Coming from either model, its default drops from `high` to `medium`. I'll state it explicitly in our Python calls:

```python
response = client.messages.create(
    model="claude-sonnet-5-6",
    max_tokens=4096,
    messages=[{"role": "user", "content": "Extract the line items"}],
    output_config={"effort": "high"},
)
```

**Tomás:** The extraction job lives on Microsoft Foundry.

**Priya:** There we deploy with **Custom settings** and choose a hosting option, which determines where prompts are processed. **Hosted on Azure** is the default, but it leaves some features unsupported and some Azure subscriptions can't get it.

**Tomás:** That leaves the research agent.

**Priya:** It's built on Claude Managed Agents. The Messages API migration steps don't cover it, so we follow the separate steps for moving an agent to a new model.